The `wait` tool is one of two ways in which a response waits for a slow call when using async tools on the Claude Messages API. In a typical run of Anthropic's async tool loop tutorial, which uses `claude-opus-5-6`, the model calls the background tool `run_tests` and then either calls `wait` or ends its turn. It might first say that the tests are running. The loop handles both cases. An ended turn doesn't finish the loop while a call is running: the loop waits for the call and sends its late result.